**How to prepare for the tool use quiz in "Claude with Amazon Bedrock"**

The quiz on tool use is Quiz 4 of 8 in the Claude Academy course "Claude with Amazon Bedrock", and it is listed at 3 minutes.

1. **Locate the quiz in the sequence.** Three quizzes precede it, on working with the API, prompt evaluations and prompt engineering. Four come later: Retrieval Augmented Generation (RAG), features of Claude, Model Context Protocol and the final assessment quiz. A completion badge closes the outline.

2. **Finish the preceding module.** Prompt engineering sits directly before Tool use. Its lessons address being clear and direct, being specific, structure with XML tags and providing examples.

3. **Work through the first half of Tool use.** After the introductory lesson, study tool functions, JSON Schema for tools, handling tool use responses, running tool functions and sending tool results.

4. **Complete the second half.** The remaining lessons are multi-turn conversations with tools, adding multiple tools, batch tool use, structured data with tools, flexible tool extraction and the text editor tool. The text editor tool is the lesson immediately before the quiz.

5. **Take the quiz, then continue.** The next lesson is "Introducing Retrieval Augmented Generation". It opens a module on text chunking strategies, text embeddings, the full RAG flow, implementing that flow, BM25 lexical search, a multi-search RAG pipeline, reranking results and contextual retrieval. That module has its own quiz at its end.